Helen administers developer laptops and had declared the company's plugin marketplace in Claude Code's managed settings. On one machine, that marketplace still stood from a different source, and Claude Code would not take it back.

Two conditions block that. The first is an unreachable declared source:

```
Marketplace "<name>", which managed settings declare, stands from another source and cannot be taken back while its declared source is unreachable
```

The second is an unreadable list of installed plugins:

```
The list of installed plugins (installed_plugins.json) could not be read, so marketplace "<name>", which managed settings declare, cannot be taken back from another source
```

The wording tells Helen where to look. With the first message, she checks whether the machine can reach the source that managed settings declare. With the second, she checks why `installed_plugins.json` cannot be read. Either condition alone is enough to prevent the marketplace from being taken back.